An internal IT helpdesk bot has been connected to several MCP servers, which supply ready-made sets of tools. Even a one-line password question now arrives with a large input token count, and the developer is considering a hand-written router that guesses which tools to attach.

The cause is that every tool definition attached to a Claude API request is input on every turn, and a few MCP servers add up to hundreds of definitions.

Tool search with deferred loading solves this on Claude Platform. The developer includes the tool search tool in the request and marks the extra tools `defer_loading`. Their definitions then load only when needed, after Claude searches for them. The 3 to 5 most used tools stay loaded so that Claude can call them without searching first. An entire MCP server's toolset is deferred with `default_config: {defer_loading: true}` on the MCP connector.